**Office JS and Python compared: two environments for the 3-statement-model skill**

The 3-statement-model skill in Anthropic's anthropics/financial-services repository gives Claude different mechanics depending on where a financial model template is being filled in. Its modeling principles apply identically in both places.

| | Inside Excel (Office Add-in / Office JS) | Standalone .xlsx file |
|---|---|---|
| Tool | Office JS, used directly | Python with openpyxl |
| Writing a formula | `range.formulas = [["=D14*(1+Assumptions!$B$5)"]]` | `ws["D15"] = "=D14*(1+Assumptions!$B$5)"` |
| Recalculation | No separate step, because Excel computes natively | Run `recalc.py` before delivery |

On the Office JS side, derived cells must never be written with `range.values`, and tabs are reached through `context.workbook.worksheets.getItem(...)`.

Office JS also carries a pitfall with merged cells. Calling `.merge()` and then setting `.values` on the merged range throws `InvalidArgument`, since the range still reports the dimensions it had before the merge. The skill's remedy reverses the order, placing the value in the top-left cell alone and merging and formatting the full range afterwards:

```javascript
ws.getRange("A1").values = [["INCOME STATEMENT"]]; const h = ws.getRange("A1:G1"); h.merge(); h.format.fill.color = "#1F4E79";
```

What the two columns share is that each writes a formula, and both examples use the same one. The skill requires this in either environment because the model has to flex when a scenario is toggled or an assumption changes, and because hardcoded values silently break every integrity check downstream of them.